One company ships two Claude-based tools: an agent that patches its mobile app's codebase and another that writes patent-landscape research reports. The platform team wants a single rule for both: newer means cheaper and better.

Anthropic's measurements back that rule only partly. On its coding benchmarks, no upgrade within a Claude model family solved fewer tasks, and most upgrades cost less per solved task. Two exceptions appeared on SWE-bench Pro problems, where the newer model solved more but cost more per solved task: Claude Opus 5 against Claude Opus 4.8, and Claude Fable 5.2 at `high` effort against Claude Fable 5.1.

Research went differently. On DeepResearch Bench II, Claude Fable 5.2 cost less per task than Claude Fable 5.1 at each effort level and scored lower. The team should test each tool's upgrade separately, comparing score and cost per completed task.